**Reusing or sharing a Claude Code mod**

Once you have copied a Claude-written mod (an event-handling plugin, made with Claude Code v2.1.287 or later) to a directory of your own, how you load it depends on who will use it. Sharing with other people goes through a marketplace: add the mod there and they can install it. For your own new sessions, start Claude Code from the shell with the mod's path, as in `claude --plugin-dir ~/mods/git-branch`.